**Q: Can I filter Indonesian stocks or look at technicals with Invezgo in Claude, or do I have to already know which ticker I want?**

You don't have to start from a ticker, because the Invezgo connector for Claude includes a stock screener for Indonesian stocks, a tool for filtering shares. Its Claude marketplace listing puts two other features in the same group. One is price seasonality, and the other is technical indicator charts, which addresses the technicals part of your question. All three apply to the connector's market, the Indonesia Stock Exchange (IDX, also called Bursa Efek Indonesia or BEI).